Kenji's product depends on one of the official Model Context Protocol (MCP) SDKs. When he hears that connection behavior may change, he worries that the protocol will move ahead while library authors are left to guess how to follow, and he starts sketching his own patch.

The MCP Transports Working Group, which evolves MCP transport bindings, names this concern among its success criteria: transport changes that affect official SDKs are coordinated with the SDK Working Group and have clear implementation guidance. Official SDKs implement transport changes, and the two groups coordinate on feasibility, reference implementations and rollout sequencing. SDK APIs and implementation details unrelated to transports are outside the Transports group's scope. Kenji follows the change in the `modelcontextprotocol/transports-wg` repository and looks for the guidance before finishing his patch.